# Decision Guide: Which Result Type to Check in the Zoom Meeting SDK for Linux

The Linux reference in the partner-built Zoom plugin (anthropics/knowledge-work-plugins) lists three sets of codes. Each answers a different question.

**Did authentication work? Check `AuthResult`.** `IAuthService::GetAuthResult()` returns it.

- `AUTHRET_SUCCESS`: authentication succeeded.
- `AUTHRET_KEYORSECRETEMPTY`: the key or the secret is empty.
- `AUTHRET_JWTTOKENWRONG`: the JWT token is invalid.
- `AUTHRET_OVERTIME`: the operation timed out.

**Did a method call succeed? Check `SDKError`.** Calls such as `Join(JoinParam&)` return this type, and `SDKERR_SUCCESS` signals success. The other listed codes describe failures:

| Code | Meaning |
|---|---|
| `SDKERR_INVALID_PARAMETER` | Invalid parameter |
| `SDKERR_UNINITIALIZE` | SDK not initialized |
| `SDKERR_UNAUTHENTICATION` | Not authenticated |
| `SDKERR_NO_PERMISSION` | No permission |
| `SDKERR_NO_AUDIODEVICE_ISFOUND` | No audio device |
| `SDKERR_NO_VIDEODEVICE_ISFOUND` | No video device |
| `SDKERR_INTERNAL_ERROR` | Internal error |
| `SDKERR_SERVICE_FAILED` | Service failed |
| `SDKERR_MEMORY_FAILED` | Memory allocation failed |
| `SDKERR_TOO_FREQUENT_CALL` | API called too frequently |

**Where does the meeting stand? Check `MeetingStatus`.** `IMeetingService::GetMeetingStatus()` returns it. With no meeting, the value is `MEETING_STATUS_IDLE`. A connection in progress shows as `MEETING_STATUS_CONNECTING` or `MEETING_STATUS_RECONNECTING`. `MEETING_STATUS_WAITINGFORHOST` means the app is waiting for the host, and `MEETING_STATUS_INMEETING` means it is in the meeting. `MEETING_STATUS_FAILED` marks a failure, and `MEETING_STATUS_ENDED` marks a meeting that has ended.

Two names are easy to confuse. `SDKERR_UNAUTHENTICATION` is an `SDKError` saying the SDK is not authenticated, whereas `AUTHRET_JWTTOKENWRONG` is an `AuthResult` naming an invalid JWT token.